Cloud admins contribute identifiers to the Enterprise Frontier Safeguards (beta) application: the IDs of your other Claude organizations, AWS accounts, Google Cloud projects and Azure subscriptions that use Claude. For Google Cloud, the value to supply is the project number. While you link a cloud account in the application, Anthropic's Verification Portal can ask if the account is for internal use or customer use. Revising that answer later can take a support request.